**The USAFacts Government Data Connector: an overview**

The USAFacts Government Data Connector is an entry in the Claude marketplace, where it carries the tagline "Give Claude a better source for government data." It links Claude to government data that USAFacts organizes and maintains. With the connector in use, a person can put questions about the state of the nation to Claude.

The listing makes two claims about the answers that come back. The first concerns origin: answers are centered in real data drawn from dozens of federal sources. Three of these are named as examples, namely the Census Bureau, BLS and Treasury. The second concerns interpretation: the numbers arrive with added context, which is meant to help Claude interpret and explain them.

Subjects that a user can raise include unemployment, housing, inflation, federal spending and the national debt. These are offered as examples of what to ask about, and they fit the scope that USAFacts describes for the connector. In its words, "We're starting with economic data and adding more government datasets over time."

Because USAFacts describes the collection as growing, the set of available data may differ from one point in time to another. USAFacts directs readers to https://usafacts.org/claude-connector/ both to learn more about the connector and to see which data is currently available.